On a whiteboard, a developer sketches a pipeline for a beekeeping advice service: upload the guide, split it up, number the pieces, ask the model, then map its references back. It looks like a week of work.

With the citations feature of the Claude API, the developer owns only the first of three stages.

1. The developer provides documents and enables citations. Each PDF, plain text or custom content document gets `citations.enabled=true`.
2. The API processes the documents. It chunks their contents, which sets the smallest unit that can be cited. PDFs and plain text are chunked into sentences, and custom content blocks are used as they are.
3. Claude responds with citations. A model such as `claude-opus-5-6` returns text blocks that can each hold a claim and a list of citations to specific locations.

What remains for the service is sending the guide and rendering the returned passages.